Adapting Claude to a particular workspace and linking it with the tools a team uses are setup tasks, as opposed to everyday habits. The person responsible for setting things up in the team's channels handles them. Both are available for Claude Tag, and Claude Academy's "Introduction to Claude Tag" course points that person to guidance on workspace customization and on tool connection as next steps.